Custom sorting cannot be combined with grouping or with certain filters in Claude Enterprise skill analytics. If a request to the Claude API's beta endpoint `GET /v1/organizations/analytics/skills` (`read:analytics` scope) contains `group_by[]`, or filters on `product`, `rbac_group_id` or `user_id`, then adding a sort field, or adding only the direction parameter `order`, yields 400. Otherwise rows can be sorted on `invocation_count`, `distinct_user_count`, `attributed_list_price`, `estimated_overage_spend` or the default `skill_name`, and any other field is a 400 too. The sort field is set with `order_by`.